Host-only flows and webinar-specific flows are the two areas that a release checklist should cover for a project built on the Zoom macOS Meeting SDK. Keeping such a checklist is recommended by the macOS Meeting SDK versioning reference, a file in the partner-built Zoom plugin that helps Claude plan, build and debug Zoom integrations.